**Briefing: why the COCOMO figure in `modernize-assess` is not a schedule**

Reports from `/code-modernization:modernize-assess`, part of Anthropic's code-modernization plugin for Claude Code, carry a number called the COCOMO index. It is computed as `2.94 × KSLOC^1.10`, where KSLOC is thousands of source lines of code. The command treats it as a relative size measure for ranking systems and never as a timeline or a cost, because the formula assumes human-team productivity. Claude is instructed to label the column "index" and never to print person-months, a date or a duration.

*In a portfolio sweep.* When the portfolio workflow is used, each survey agent returns a row of metrics and the workflow computes the index in code, which keeps the formula identical across rows. A sweep cut short by a dead session can be relaunched with `resumeFromRunId`, and finished systems come back from cache. The result appears in `analysis/portfolio.html` as the Complexity index column, graded green to red like the Risk column. The other columns are System, Lang, KSLOC, Files, Complexity per KSLOC, Most complex file, Dep Freshness and Doc Coverage %, and a 2–3 sentence recommendation states which system should go first and why.

*In a single-system assessment.* The inventory step runs `scc` on the code at `legacy/$system`. Claude uses scc's COCOMO figure only as a relative scale index and ignores the "Estimated Schedule Effort" and dollar lines. According to the command, those lines project a human-team timeline and budget that are invalid for agentic modernization.

*Without `scc`.* The inventory step switches to `cloc`, and Claude works out the index by hand with the same formula. If `cloc` is also absent, it counts lines with `find` + `wc -l` by extension. Claude says which tool it used.